**Practice problems: after a `409` on a Claude Tag domain entry**

The setting is the Claude Tag API, in beta for Claude Enterprise organizations (`anthropic-beta: experimental-claude-tag-2026-10-21`). A Bundle holds two domain entries, A and B, each of which allows or blocks hosts according to its `match` and `action`.

**Problem 1.** A script adds a third entry whose `match` and `action` are the same as A's. It receives `domain_already_exists`. Should it delete A and try again?

*Solution.* It shouldn't. A already does what the new entry would do, so the script uses A. The ID of A arrives in `error.details.domain_id`.

**Problem 2.** A script updates B so that B would become identical to A, and it receives the same code. What does B do now, and what remains to be decided?

*Solution.* The update was refused, so B allows or blocks exactly what it did earlier. If A is meant to replace B, the script deletes B, the entry that it tried to update.

**Problem 3.** After the cleanup, an administrator wants to see which settings are in effect for a Slack channel, and the origin of each. Where does she look?

*Solution.* She reads what applies in the channel, which shows every setting together with where it comes from.

**Problem 4.** A colleague wants to know which settings a recent change affected. Does the answer to Problem 3 cover this?

*Solution.* That read is the tool for checking what applies. To check what changed, he consults the Claude Tag Activity Feed events, which show the settings that a change touched.